# Handing security checks to a separate helper

After changing login code, Sofia opens a second Claude Code session and pastes in a security brief, so the review stays apart from her main work. She would like her team's plugin to handle that.

A subagent fits. It is a separate assistant, with its own instructions and context window, that Claude can delegate a task to. In a Claude Code plugin, each Markdown file under `agents/` defines one. Sofia creates `agents/security-reviewer.md`:

```markdown
---
name: security-reviewer
description: Reviews code changes for security issues. Use after edits to authentication or input handling.
model: sonnet
---

You are a security reviewer. Read the changed files and report injection, authentication, and secrets-handling risks.
```

The frontmatter names the subagent, says when to use it, and sets `model: sonnet`. The body below it is the system prompt. If the manifest sets the `agents` key, that key replaces the `agents/` scan.